`@anthropic-ai/sdk/helpers/beta/toolsets` is the import path for the building blocks of a browser toolset driver in the Anthropic TypeScript SDK: the base class `BetaAbstractBrowserToolset20260801` and the types `BetaBrowserToolsetOptions` and `BetaToolsetCallContext`. The generated types, such as `BetaBrowserNavigateInput` for the `navigate` member's input, live at a different path, `@anthropic-ai/sdk/resources/beta`. A driver file for the beta toolset typically imports from both.

```ts
import {
  BetaAbstractBrowserToolset20260801,
  type BetaBrowserToolsetOptions,
  type BetaToolsetCallContext,
} from '@anthropic-ai/sdk/helpers/beta/toolsets';
import type * as Beta from '@anthropic-ai/sdk/resources/beta';
```